A sales operations analyst named Tomás wants a script that attaches a PDF to a partner's pending deal and later pulls down whatever documents are already attached to it. He asks which Zoom permissions cover the two directions.

Two granular OAuth scopes, the permission strings that Zoom pairs with individual API endpoints, cover the work. The scope tables in the Zoom plugin for Claude (`skills/oauth/references/granular-scopes.md`, in the anthropics/knowledge-work-plugins repository) list them under Zoom Commerce, Platform. Getting the details of all files associated with a quote or deal registration uses `zoom_commerce:read:file:admin`, and downloading one of those files uses the same scope. Uploading an attachment PDF file in the context of a deal registration or quote uses `zoom_commerce:write:file:admin`.

Because Tomás both uploads and downloads, his script involves both scopes. A version that only listed and downloaded files would involve just the read scope.